**Token and request counts in `results` rows**

`results` rows from the Claude API endpoint `GET /v1/organizations/analytics/usage_report` report token counts in `uncached_input_tokens`, `cache_read_input_tokens`, `output_tokens` and a `cache_creation` object, plus a `requests` count:

```json
"cache_creation": {
  "ephemeral_1h_input_tokens": 0,
  "ephemeral_5m_input_tokens": 0
},
"cache_read_input_tokens": 0,
"output_tokens": 0,
"requests": 0,
"uncached_input_tokens": 0
```

`requests` is a number or null, and for sandbox or code-execution events it counts execution spans rather than HTTP requests. The endpoint is a legacy Claude Enterprise report requiring the `read:analytics` scope; new integrations should use `GET /v1/organizations/analytics/usage`.